**My InstructionsLoaded hook in Claude Code logs every instruction file. I only care about the ones pulled in mid-session. Do I filter by file name in the matcher?**

The matcher doesn't look at file names. For the `InstructionsLoaded` event, which fires when a `CLAUDE.md` or `.claude/rules/*.md` file is loaded into context, the matcher runs against `load_reason`, the input field that says why the file was loaded. To fire only for lazy loads, use:

```json
"matcher": "path_glob_match|nested_traversal"
```

For the opposite case, files loaded at session start, use:

```json
"matcher": "session_start"
```

If you need the file name as well, your handler can read it from the `file_path` input field.